**Giving a cramped calendar more room**

Marguerite runs a small yoga studio and uses a booking calendar that appears inside her Claude conversations. The calendar feels cramped between messages, and she has been zooming her browser out to read it.

The calendar is an MCP App, and the copy shown in her chat is an inline view. On the web and in Claude Desktop, Claude shows an icon above an inline view called the expand button. Clicking it opens the view in the side panel, next to the conversation, which stays visible so she can keep chatting. Where the panel can't open, such as in a narrow window, the view opens full screen and fills the chat area.

The button may be missing. Claude doesn't show it for a view that doesn't support the `fullscreen` mode, and her organization may not have access to the side panel.